# Comment-related save refusals on the Security posture page

On the Security posture page in claude.ai, a member attests on a control by saving a value with **Attest**. The saved attestation can carry a comment. The page deliberately refuses a save when that save might delete a comment that is hidden from the person saving. Choosing another value and renewing with the same value get the same refusal.

Two similar messages report this situation.

**The organization cannot see the comment.** The message reads "This control's attestation has a comment that this page no longer shows for your organization". The attestation gives no advance notice, and the text appears only after you click **Attest** in the dialog box. Contact your Anthropic account team first. Do not retry the save, do not ask another member to retry it, and do not clear the attestation first.

**A comment could not be loaded.** The message reads "This attestation may have a comment that couldn't be loaded." It is visible on the attestation itself and in the dialog box, where **Attest** cannot be clicked. Reload the page and try again, and leave the attestation uncleared.

The text that claude.ai displays can differ from these quotations in wording or in language, so identify a message by its meaning and by the moment it appears. For an accepted risk on an automatic control or an information-only control, the messages also say "accepted risk" for "attestation" and "reason" for "comment."

Under either message, a refused save leaves the attestation as it was, and the Activity Feed records no activity for the attempt. The page can refuse saves for other causes too, with other messages.